Three certificate authorities (CAs) are listed on the tunnel page of a furniture retailer's Claude Enterprise organization, and the platform lead wants two of them gone. The retailer's inventory MCP server is reached through an MCP tunnel with separate installs of the tunnel stack in two warehouses, and nobody remembers which entry belongs where.

The step to take first is printing the CA fingerprint on every install, and only then asking an Owner (either an Owner or the Primary Owner) to revoke anything. Each fingerprint identifies the CA that its install depends on. The order matters because revocation takes effect at once: any install still using a revoked CA fails requests immediately, and keeps failing until an Owner adds the CA again or the team replaces it. On a release before 3.0.0, the lead asks the Anthropic account team for the fingerprint and revokes no certificate until then.